**Finding templates and icons for a scientific figure**

A scientist preparing a figure can speed up the work by starting from a suitable template and matching icons. Claude can run that search when the BioRender connector is in use, finding relevant items in BioRender's template and icon collection. This connector is part of Claude for Life Sciences, which links Claude to tools that research teams use daily.